The "Dataset size vs. effect size" check in the eval-audit-and-sweep audit checklist, from Anthropic's "Picking the Right Model" workshop, starts by counting the examples. Twenty to fifty realistic, fast-to-run examples are usually enough to start, because early on the differences of interest are large relative to noise. More tasks should be added as the product matures. For stable comparisons between closely matched systems, the checklist calls ~50+ cases per slice of interest, with confidence intervals reported alongside the point estimate, a reasonable target. With a smaller set, it says to run multiple trials per example and report the spread.